**Questions and Answers: Extensions and Authorization in MCP's Fifth Spec Release**

*When was the release announced, and by whom?*
Anthropic's Claude changelog reported on July 28, 2026 that the fifth spec release of the Model Context Protocol (MCP) had gone live. Its one-line summary read: "The fifth MCP spec release brings a stateless core, a versioned extensions framework, and hardened authorization."

*What is the versioned extensions framework?*
It is a formal path for adding things to MCP while leaving the core protocol unchanged. The changelog's examples of such additions are interactive UIs and long-running work, and it lists the change under the heading "Standardized extensions."

*What ships under that framework?*
The announcement names two items, MCP Apps and Tasks. Both ship under the versioned extensions framework as of the fifth release.

*What does "hardened authorization" mean here?*
It means that authorization in MCP was brought into line with production deployments of OAuth 2.0 and OIDC. The practical result stated in the changelog is that an MCP server needs no workarounds to connect to an enterprise identity system.

*Which identity systems are mentioned?*
Entra and Okta are named. They are introduced with "such as," so they serve as examples of enterprise identity systems and not as a complete list.

*Did Claude products support the release on the day of the announcement?*
The July 28, 2026 entry said that support was rolling out across Claude products. It described a rollout under way at that date and did not say that the rollout was complete.